"Is it finished?" asks the editor of a crossword site whose clue-writing feature runs on Claude. The developer has a script that executes, but nobody has read the test puzzles or checked how clues get scored.

The `/claude-api build-eval` workflow in the claude-api skill gives a definite answer. An eval there is a set of input examples, a way to run the app on each one, and a way to grade each output. Two sign-offs are always required, one on the inputs and one on the grading method. Once they are cleared, the eval is ready to hand over as four things:

1. an input set the user has reviewed
2. a grading method the user has validated
3. a runnable script
4. a baseline number

The crossword developer still needs both sign-offs and a baseline score before calling the eval done.